# Decision guide: choices when configuring an agent in Claude Managed Agents

Four questions cover several settings of an agent in the beta Claude Managed Agents API.

**Which principal should runs execute as?** The execution identity is the execution principal for the agent's runs. `BetaManagedAgentsExecutionIdentityParams` offers two options. `service_account` is the default, and `aws_role` is the alternative.

**How should the tools of an MCP (Model Context Protocol) server behave by default?** `BetaManagedAgentsMCPToolsetDefaultConfigParams` applies to all tools from the server. Leaving its optional `enabled` field unspecified means true, so setting it to false is what makes the tools disabled by default. The optional `permission_policy` sets the server's default policy, and the choice lies among `BetaManagedAgentsAlwaysAllowPolicy`, `BetaManagedAgentsAlwaysAskPolicy` and `BetaManagedAgentsAutoPolicy`. The resolved defaults have the type `BetaManagedAgentsMCPToolsetDefaultConfig`.

```json
{ "enabled": false }
```

**May the agent define agents of its own?** Such agents are called inline agents. The agent creates the definition in a workflow run's plan or when spawning a session thread, and the result is not saved. The enabled variant of `BetaManagedAgentsMultiagentInlineAgents` allows this, and the disabled variant does not.

**How should an existing agent be named in a `predefined_agents` list?** Each entry is a `BetaManagedAgentsMultiagentPredefinedAgentParams` value. An agent ID string is the plain form. An `agent` reference is the form that accepts an optional `version`. The `self` form points to the agent that owns the configuration.